**Q: New to the Python Agent SDK here. When Claude changes a file with the Edit tool, what arguments does it send? Will it swap every match by default?**

It won't. The `replace_all` flag, which replaces all occurrences, is optional and defaults to False.

The `Edit` tool's input in the Claude Agent SDK for Python has three other fields, all strings: `file_path` is the file to modify and must be an absolute path, `old_string` is the text being replaced, and `new_string` is the text that takes its place. An input that renames a function throughout one file looks like this:

```python
{
    "file_path": "/home/dev/app/utils.py",
    "old_string": "load_cfg",
    "new_string": "load_config",
    "replace_all": True,
}
```